**Choosing hostnames for a Linked billing app**

Hostname choices for a Linked billing app (Claude Platform OAuth, beta) are easiest to revise before submission. The app's domain is its homepage hostname without a leading `www.`, and the publishing rule is that each redirect URI sits on that hostname or one of its subdomains.

| Homepage | Redirect URI host | Fits the rule? |
| --- | --- | --- |
| `https://www.example.com` | `auth.example.com` | Yes, a subdomain |
| `https://app.example.com` | `auth.example.com` | No, a sibling |
| `https://app.example.com` | `localhost` | Exempt |

`127.0.0.1` and `[::1]` are exempt like `localhost`. The sibling layout passes when domains that the organization already proved cover the homepage and every non-local redirect URI. Correct hostnames aren't sufficient alone: publishing also stays blocked until client authentication is set up.

Proving a domain means placing a TXT record from the Claude Console in its DNS, clicking **Check**, and getting **Proven**. Since DNS can take up to 48 hours to reflect the record, fetch it ahead of time through **Prove your domain** in the checklist on the app's page, which also sets the homepage.

How a later move plays out depends on status:

- **Testing:** the Console looks for proven domains only at publishing.
- **In review:** the homepage and all non-local redirect URIs must be on the organization's proven domains already. If not, the edit is refused and no proof step is offered, so the move waits for the review to end.
- **Active:** the save dialog can name unproven domains, which you prove in sequence with **Next domain** or **Continue**.